**Organization settings > Capabilities for Claude Science web access**

**Organization settings > Capabilities** is where an Owner on a Team or Enterprise plan checks web access for Claude Science (beta). If Claude can't reach a website or database, the Owner should confirm that the **Allow network egress** and **Allow plugin-listed web requests** toggles are on. A site that was added by a plugin update may need to be allowed there too. Searching scientific databases and other websites may not be available for every organization.